Repeated image errors in a long Claude Code conversation can trace back to timing. Images added while Claude was still working were once sent to the API at full original size, without the resizing applied to other attachments. This happened in three places, VS Code, the Desktop app, and the Agent SDK, and it affected Claude Code releases before v2.1.299.